**Q: Checking my understanding of the payroll-prep skill in Anthropic's Small Business plugin: the version shown in chat is basically the totals and a few key lines. Right?**

Correct. The chat summary output of the payroll-prep skill contains four things. The totals block gives hours, gross wages, employer taxes where a payroll provider supplies them, and total cash. The variance line names the driver of any move over 10% from the prior period. The cash line states how much the run takes from the account and by what date. The fourth item is the flag count. Row-level detail, including every punch, is in the skill's XLSX run sheet output.